**I assumed the Console logs every token exchange attempt. Mine left nothing behind. Is logging broken?**

Probably not, because Workload Identity Federation doesn't record every attempt in the Claude Console's authentication history, and the gap itself narrows the search. Check which status `POST /v1/oauth/token` returned. A `400 invalid_request_error` never creates an entry, since Anthropic rejects such requests before it confirms the rule's organization; the response message names the problem directly. A `401 authentication_error` with no matching entry usually means Anthropic didn't recognize the `federation_rule_id` you sent. In that case, compare your `fdrl_...` value with the rule ID shown in the Claude Console.